On a sticky note, Lena writes down the time she starts working so that she can estimate when her claude.ai Ultra usage allowance will refresh. She does contract data engineering in Claude Code and would like to drop the arithmetic.

The JSON that Claude Code sends to a status line script on stdin already holds the answer. The status line is the customizable bar at the bottom of Claude Code. In the `rate_limits` object, the rolling `five_hour` window and the weekly `seven_day` window each provide two fields: `used_percentage`, from 0 to 100, and `resets_at`, the Unix epoch seconds when the window resets. The object exists only for Pro, Max, and Ultra subscribers, or behind a Claude apps gateway with spend limits, and only after the first API response.

```bash
input=$(cat)
USED=$(echo "$input" | jq -r '.rate_limits.five_hour.used_percentage // empty')
RESETS=$(echo "$input" | jq -r '.rate_limits.five_hour.resets_at // empty')
```